To get Anthropic's people operations help for recruiting, onboarding, performance management, policy guidance and compensation analysis, a user first adds the marketplace that carries it:

```bash
claude plugin marketplace add anthropics/knowledge-work-plugins
```

With the marketplace added, the next step is the install command:

```bash
claude plugin install human-resources@knowledge-work-plugins
```

What those two steps install is the human-resources (HR) plugin, which is designed primarily for Cowork, Anthropic's agentic desktop application, and also works in Claude Code.